**Opting in to a capability that isn't yet in the standard API**

Features that have not joined the standard Claude API are reached through beta headers. Attaching memory stores to agent sessions that run in your own self-hosted sandboxes is one such feature: it belongs to the Managed Agents API and is in beta for all models, so no model choice removes the requirement. The header to send for it is `managed-agents-2026-04-01`.